Typing `@` in the dispatch input of Claude Code's agent view (research preview, opened with `claude agents`) lists directories where a new session can run. Three kinds appear: Git repositories one level below the launch directory; registered git worktrees of the repository you launched from that live inside its directory tree, such as those Claude creates under `.claude/worktrees/`, labeled with their checked-out branch; and any directory that already has a session in the list. A directory whose name contains a space isn't listed.